A vendor sells a market-research assistant that customers deploy on different clouds. Its code trims long research sessions into a summary on command, and the developers keep a separate table of allowed Claude models for each deployment target.

That summarizing is on-demand compaction, in beta on the Messages API: a request with `"compaction": {"type": "summarize"}` and the `compact-2026-09-04` header yields a signed summary block. Three of the vendor's tables can become one. Claude Models on Google Cloud (Anthropic managed), Claude Models on Google Cloud (Google managed) and Microsoft Foundry (hosted on Anthropic) support the feature on identical models.

The shared set equals the Claude API's list minus Claude Mythos Preview. It covers Fable and Mythos 5.2, 5.1 and 5; Opus 5.6, 5.5, 5, 4.8, 4.7 and 4.6; Sonnet 5.6, 5.5, 5 and 4.6; and Haiku 5.5. Microsoft Foundry (hosted on Azure) lists only seven models and needs its own table.